# Code review: paging through project tag keys

A teammate submitted a shell script that collects every project tag key, archived keys included, from the Claude Admin API's List Project Tag Keys endpoint. The Admin API for project tags is in beta for eligible Claude Enterprise organizations. The submitted version:

```bash
URL=https://api.anthropic.com/v1/organizations/apps/project_tag_keys

# first page
curl "$URL?include_archived=true&limit=5000" \
    -H 'anthropic-beta: ce-project-tags-2026-10-09' \
    -H "Authorization: Bearer $ANTHROPIC_API_KEY"

# following pages
curl "$URL?page=$CURSOR" \
    -H 'anthropic-beta: ce-project-tags-2026-10-09' \
    -H "Authorization: Bearer $ANTHROPIC_API_KEY"
```

**Comment 1: `limit` is out of range.** The page size runs from `1` to `1000`, so `5000` is above the maximum. Use `1000` for the largest pages. The follow-up call omits `limit`, which means the default of `20` items per page.

**Comment 2: the follow-up call changes `include_archived`.** A cursor passed as `page` must be sent with the `include_archived` value of the request that returned it. Leaving the parameter out makes it `false`, which differs from the first call's `true`, so the API answers `400`.

**Comment 3: there is no stopping rule.** Each response holds `data`, the `BetaProjectTagKey` objects on that page in newest-first order, and `next_page`. Set `CURSOR` from `next_page` and end the loop once it is `null`, which signals that no results remain. The cursor is opaque, so the script should pass it back without parsing it; `page` allows at most 1024 characters.

The corrected follow-up call:

```bash
curl -G "$URL" \
    --data-urlencode "page=$CURSOR" \
    -d include_archived=true \
    -d limit=1000 \
    -H 'anthropic-beta: ce-project-tags-2026-10-09' \
    -H "Authorization: Bearer $ANTHROPIC_API_KEY"
```